# Where to take access program and restricted model questions

Questions about access programs and restricted models go to one of two places during a migration from Claude Enterprise to Claude Desktop on a third-party provider (Claude Desktop on 3P). Grants and limited-availability models are matters for your Anthropic account team. Applications, along with the cloud accounts that an organization links, are dealt with in the Verification Portal.